A job gated on a GitHub deployment environment sends a `sub` claim ending in `environment:<name>`, whereas a push ends in `ref:...` and a pull request in `pull_request`. If a Claude API federation rule expects one ending and receives another, the Workload Identity Federation (WIF) exchange is denied; this mismatch is the most common cause on the GitHub Actions side. To confirm it, open `https://platform.claude.com/keys/workload-identity?tab=history` in the Claude Console, where the deny reason usually appears on the attempt's entry, and look for `match_subject_prefix`.